Attaching a managed policy is not enough to let an IAM principal assign a role to an agent for Managed Agents scheduled deployments (beta) on Claude Platform on AWS. The principal that fills in the agent's `execution_identity` must be permitted to pass that specific role, which has to live in the same AWS account. None of the managed policies includes the required action, `iam:PassRole`.